**Q: In the results of `anthropic_beta_deployments`, I can spot archived deployments by checking for `status == "archived"`, right?**

No, that value doesn't exist. In this Anthropic Terraform provider data source, a Claude Managed Agents deployment's computed `status` is either `active` or `paused`. An archived deployment reports `active` and has `archived_at` set to the time it was archived. For a deployment that isn't archived, `archived_at` is null, so that is the attribute to test. Archived deployments are excluded by default and appear only when `include_archived` is true.

The `paused_reason` attribute goes with the other status. It explains why a deployment is paused, is non-null exactly when `status` is `paused`, and is null otherwise.